**Q:** I'm new to this and building a little monitoring dashboard for Claude Managed Agents. It lists sessions, fetches details on some of them, and follows live events for a few. How often can it call the API?

**A:** Everything you describe is a read operation. Claude Managed Agents (beta) allows 1,200 requests per minute on read endpoints for each organization, and retrieve, list, and stream all sit in that group. Following live events through a stream endpoint is therefore counted as a read, alongside your listing and fetching. As an example, a dashboard that retrieves 100 sessions every five seconds sends 1,200 requests in a minute and leaves no room for anyone else in the organization. Create endpoints have their own limit of 300 requests per minute, and organization-level spend limits and usage-tier rate limits apply too.